`com.anthropic.models.beta` is the import prefix for `AnthropicBeta`, where the Claude API Java SDK defines its beta-flag constants. This prefix is distinct from the longer `com.anthropic.models.beta.messages`, which holds beta-endpoint types such as `BetaMessage` and `BetaStopReason`. A file that needs the constants as well as those types imports from both packages.

```java
import com.anthropic.models.beta.AnthropicBeta;
import com.anthropic.models.beta.messages.BetaMessage;
```